# Reference: custom role permissions for Claude Science compute (Enterprise)

Enterprise organizations that use custom roles must grant permissions per role, on top of the organization-wide Claude Science settings. What a role needs depends on where its members run code.

| Where code runs | Permissions to turn on |
| - | - |
| The member's own computer | **Local code execution** |
| Directly on a Mac, Windows PC, or Linux computer | **Local code execution**, **Claude Code**, **Claude Code cloud sessions**, **Claude Code remote control** |
| Server, lab machine, or cluster with remote control | **Claude Code**, **Claude Code cloud sessions**, **Claude Code remote control**, **Computer access** |
| Over SSH | **Claude Code** and **Computer access** for **Add compute**; **Local code execution** to run Claude Science code; **Connect to SSH hosts** if the organization had the standalone app turned on |

**Running directly.** The permissions in the second row aren't sufficient alone. An Owner also has to leave **Desktop** on in **Organization settings > Claude Code**. Some organizations, HIPAA organizations among them, can't run code directly.

**Role limits on SSH.** The standalone Claude Science desktop app has closed, and Claude Science now lives in Claude. An organization that limited SSH by role keeps that limit for chats and Cowork tasks, as long as the standalone app was turned on at the time it closed. The Claude desktop app must be version 18.57950.2 or later, because older versions apply neither the role limit nor the organization's **SSH** setting. Members of HIPAA organizations, and members who connect through a proxy that changes or removes standard browser headers, should update to 20.35637.0 or later once it's available, since earlier versions stopped applying the limit for them.